**Which fully qualified class names do I import in PHP for Claude's async tools, and how are they used?**

Both extra classes are under `Anthropic\Messages`. `Anthropic\Messages\WaitTool20261101` is the wait tool that must appear in `tools`. `Anthropic\Messages\ToolResultBlockParam\Status` provides the value that marks a slow call's first `tool_result` as still running.

```php
use Anthropic\Messages\WaitTool20261101;
use Anthropic\Messages\ToolResultBlockParam\Status;

$client = new Client(requestOptions: ['maxRetries' => 10]);
$waitTool = WaitTool20261101::with(maxWaitSeconds: 600);
```

For the running result, pass the named argument `status: Status::RUNNING` in `ToolResultBlockParam::with(...)`, and send a second result for the same call once the work is done. The retry count goes inside `requestOptions`, here set to 10. A block with `status` can't also have `is_error`, and the Messages API needs no beta header for async tools.